Whether a chat conversation or a document should rank higher depends on what the user asked. A "what did we discuss" query puts conversations ahead of docs. A factual question orders things differently, with official docs at the top, wikis next and chat messages last. This question-dependent ordering is the authority factor that Claude is told to apply when ranking results under the `search` skill of Anthropic's enterprise-search plugin.